**New to evals here. My Claude API test cases were merged from three spreadsheets, and I worry that some rows are broken. Is the set too big to check?**

No set is too big for programmatic checks, which are scripted tests that load every case. For broken data, have the script test schema validity (whether each case has the expected structure), count missing fields, and flag rows that are obviously malformed. Add duplicate rates, label or category balance, and length distributions to the same script. Checks like these are cheap and exhaustive. They expose skew, duplicates, truncation and broken rows whatever the size of the set, and they form the first tier of a case-set audit, ahead of any close reading.